`client.beta.sessions.threads.retrieve` is the Python and TypeScript SDK call for GetThread in Claude Managed Agents (beta); in Go it is `client.Beta.Sessions.Threads.Get`. It fetches a single session thread, which is one subagent's event stream within a multiagent session. The thread that comes back carries five things: an `agent` snapshot, `status`, `parent_thread_id`, `stats` and `usage`. The underlying request names both the session and the thread:

```http
GET /v1/sessions/{session_id}/threads/{thread_id}
anthropic-version: 2026-10-21
anthropic-beta: managed-agents-2026-04-01
x-api-key: <key>
```